**There seem to be two routes for putting a service account in a workspace. Does it matter which one I call?**

Both produce the same membership. In the Claude API's beta organization methods, Add Workspace To Service Account mirrors the workspace-side call and approaches the relationship from the service account's end:

```
POST /v1/organizations/service_accounts/{service_account_id}/workspaces
POST /workspaces/{workspace_id}/service_accounts
```

The first route puts the service account's ID in the path and takes `workspace_id` and `workspace_role` in the body. The second is addressed by the workspace's ID. Since the resulting membership is identical, one call is enough, and you can pick the route that fits how your code is organized. The service-account route needs an OAuth access token with the `org:admin` scope; an Admin API key won't work for it.